Caching of prompts on the Claude API is a standing measure rather than a temporary fix. As a free win, a lever that cuts the bill without reducing output quality, prompt caching is applied in the first phase of cost optimization together with input-token hygiene, loop hygiene, output-token hygiene and batch processing. Once enabled, it stays on permanently, including while tradeoffs such as effort or model choice are explored later.